**Where a project's goal and rules are entered**

A one-line aim like "Hold p95 API latency under 200 ms" gives Claude something to work toward in a Claude Code project, a public beta feature. At creation it goes in the optional **What do you want to work on?** field of the **New project** dialog, and if you skip it, **Project settings > Memory** accepts a goal afterward. Lasting rules for threads, the project's worker sessions, have a different home: project instructions, available once the project has been created. The label shown in the **Projects** list comes from the dialog's **Name** field.